In a Safety Case file, `updated_at` changes only when Anthropic writes the file to the bucket in your cloud account. In Anthropic's Safety Cases API (beta, part of the Compliance API), the same field also changes when a Safety Notice, a message from Anthropic, names the Safety Case. Precision differs as well. API times include fractions of a second, as in `2026-11-23T18:42:07.106255Z`, while file times are in whole seconds, and the file's `created_at` can be slightly earlier.